**A project that can approve commands gets no watch**

If a project configures something that could approve commands, Claude Code declines to begin its follow-up work on a pull request. That follow-up is called a watch, and it normally starts from `/steward` or after a `/ship` review. The blocker in this case is a project hook. To resolve it, read the message: it identifies the file involved and describes the change to make. One example of such a file is `.claude/settings.json` in the checkout, when it holds a `PermissionRequest` or `PreToolUse` hook on shell commands.